**I keep maxing out on Claude for Government. If I get bumped to a bigger plan, does my usage go back to zero?**

No. Your organization owner can move you to a seat tier (the allowance package assigned to you) with a larger allowance, but the usage you've already built up in the 5-hour and 7-day windows carries over when an administrator changes your tier. The only thing that changes is the size of the allowance your usage is measured against.

A reset is a separate action. If you are on a self-managed seat tier, your organization owner can also reset your usage limits.